**Questions from a learner planning to take "Claude Code in action"**

*Where is the course offered, and what is its shape?*
It is one of the courses on Claude Academy, and its subject is Claude Code. Four teaching sections come first: "Steer the work", then "Configure Claude", then "Automate repeat work", and finally "Verify and share". A quiz closes the course.

*I run long sessions in Claude Code. Which lesson title addresses that?*
Look for "Steering long sessions". It sits in "Steer the work", the first section, and no other lesson shares that section with it.

*Does every section end with its own quiz?*
No. "Claude Code in action" has one quiz for the entire course, called "Course quiz". You reach it only after the four teaching sections in the course order.

*How much time should I set aside for the quiz?*
Claude Academy gives its length as 3 minutes.

*What comes directly before and after the quiz?*
The lesson immediately before it is "Plugins". The item immediately after it is the completion badge, which is the last entry in the course.